Approach B, titled Visual Estimation, is the fallback method in the pdf skill's FORMS.md (anthropics/skills repository) for locating fields on a PDF form that has no fillable fields. It is meant for scanned or image-based PDFs in which structure extraction found no usable text labels. FORMS.md gives one example of this condition: all of the extracted text shows as "(cid:X)" patterns. The preferred method, Approach A, depends on extracted labels and is used when they are found.